**`cursor` in MCP `events/poll`**

The `cursor` marks a subscription's position in the MCP Events extension, as accepted in SEP-3415 (Final, created 2026-10-05). Its value is defined by the server and opaque to the client, which stores it and passes it back on the next `events/poll`. Sending `null` in a request means "start from now": the server returns no events, only a fresh cursor for later polls.

```jsonc
// first poll
{ "name": "email.received", "arguments": { "from": "*@anthropic.com", "redact_pii": true }, "cursor": null }
// next poll, reusing the returned value
{ "name": "email.received", "arguments": { "from": "*@anthropic.com", "redact_pii": true }, "cursor": "historyId_99842" }
```